**Q: `low` effort versus time-awareness prompting for a Claude agent: which cuts more? Also, any sample code?**

Lowering effort to `low` cuts more. Anthropic measured a Claude Opus 5.5 agent at `medium` effort with two time changes: telling it that time matters and showing the elapsed time on every request. Dropping effort to `low` saved more time and more cost than those changes did, and it also lost more score. Compare both on your own tasks to see which loss is acceptable.

For working code, the Claude Cookbook recipe "Multi-agent teams under latency pressure and budgets" applies both time changes to a team of agents. It is the notebook `patterns/agents/latency_multi_agent.ipynb` in the `anthropics/claude-cookbooks` GitHub repository.